**Questions and answers: Warp's stack and its open-source agents**

*Who started Warp, and what is it built with?*
Warp is an AI-powered terminal and agentic development environment founded in 2020 by its CEO, Zach Lloyd. Rust, Golang, GitHub Actions, the Claude Platform and an internal agent orchestration platform named Oz make up its listed stack.

*How widely was Warp used in August 2026?*
A claude.com article dated August 26, 2026 reported 800K monthly developers, use by 56% of the Fortune 500 and $73M raised. It also counted 40M total Warp Agent conversations and 10M Claude Code sessions run inside Warp to date, at 400K+ per week.

*Which agents work on Warp's open-source repository?*
Separate agents handle spec-writing, review and triage across the entire repo. Each has its own self-improvement loop built on skills, the files that encode an agent's knowledge. Lloyd said hundreds of people were contributing and that Warp was doing thousands of code reviews.

*What part does GitHub Actions play in triage?*
Filing a new GitHub issue causes a GitHub Action to fire the triage agent. The agent assesses complexity and feasibility, applies labels and suggests a direction for the fix. It relies on an inner skill file with domain knowledge about the meaning of each label and about researching the codebase before acting.

*What part does Oz play?*
Oz hosts the improver skill, which refines the inner skill. It runs there as a scheduled "update triage" agent. In Warp's demonstration this agent authenticated to GitHub and ran a Python script bundled with the skill to pull recent issues carrying feedback. It then summarized those issues into a JSON file and read the file back into context.